**Partway through a conversation I want to swap the advisor from `claude-opus-4-8` to `claude-opus-5-6`. Any gotchas?**

Two things need attention with the Claude Messages API advisor tool (beta, header `advisor-tool-2026-03-01`).

First, your code must cope with both result variants. As an advisor, `claude-opus-4-8` returns plaintext `advisor_result` content with `text`, while `claude-opus-5-6` returns `advisor_redacted_result` content with `encrypted_content`. After the swap your history can hold both kinds, so check `content.type` on each `advisor_tool_result` block and send every block back unchanged.

Second, the advisor's `model` lives in the tool definition, so changing it edits `tools`. If the conversation contains thinking blocks, that edit needs extra care, and you should review the advisor tool's multi-turn conversation guidance first. The new advisor must also form a valid pair with the executor, the model running your request.